**Someone joined on the 20th. Does their Claude spend window run from the 20th?**

*We're on Claude Enterprise, and I assumed it followed each person's start date.*

It follows the calendar. Monthly spend resets at 00:00 UTC on the first of each calendar month, so this member's next reset comes on the 1st.

In the Spend Limits API, `period` is the recurring window over which a spend limit is enforced and spend resets. `monthly` is the only supported value. Still, treat `period` as an open set, and don't let your code fail on a value it hasn't seen. If you store limits, remember that a spend limit is identified by its `(scope, period)` pair rather than by scope alone.